# Five questions about reaching Claude through an OpenAI SDK

**What is the compatibility layer for?**
Anthropic offers an OpenAI SDK compatibility layer so that code written for an official OpenAI SDK can send requests to the Claude API after a few edits. Its main purpose is testing Claude models and comparing their capabilities.

**Can a production service depend on it?**
For most use cases, it is not considered a long-term or production-ready solution. The layer is meant to stay fully functional and free of breaking changes, but the reliability and effectiveness of the native Claude API come first for Anthropic. Features such as PDF processing, citations, thinking, and prompt caching belong to the full feature set, and the native API gives the best experience with them.

**Does code built on OpenAI's Responses API carry over?**
No. `POST /v1/responses` is unsupported. The layer serves Chat Completions at `POST /v1/chat/completions`, so a Responses call has to be rewritten as a Chat Completions call before it can reach Claude.

**Can a test include a voice recording or an attached document?**
Not through this layer. Audio and file inputs are unsupported, and a message containing an `input_audio` or `file` content part causes the request to fail with a 400 error. A test that depends on Claude reading a PDF belongs on the native Claude API.

**Will a long, repeated prompt be cached?**
Prompt caching is unavailable in the compatibility layer. An evaluation that needs it must call the native Claude API.